Empty thinking blocks are part of the conversation history and should be sent back to Claude Sonnet 5.6 along with everything else. The Messages API checks that nothing before a returned thinking block has changed, covering the system prompt, tools, and messages. Omitting a thinking block because it's empty can fail that check. On Claude Sonnet 5.6, a failed check yields the "bound to a different conversation" 400 error by default.